A 429 Too Many Requests response does not immediately end a call made with the Anthropic TypeScript SDK under default settings. The same holds for a 5xx server error, a 409 Conflict, a 408 Request Timeout, a timeout, or a connection error. For these failures, the SDK may send the request as many as three times: the original attempt plus up to two more. This is the SDK's default retry behavior for Claude API calls.